`@builtin` at the end of a plugin ID marks one of the plugins built into Claude Code. The shell command `claude plugin details` treats such IDs specially when the lookup fails. In place of its usual not-found text, it prints a message that points to the two places where built-in plugins are listed:

```text
Plugin "<name>@builtin" not found. To see the built-in plugins, run `claude plugin list`, or /plugin in a session.
```